**Rule out activation and timing before debugging anything else**

Under 2 hours since Anthropic enabled your connector's sign-up offer? Then waiting and retrying is the right response to seeing nothing in Claude. If Anthropic never enabled it, that alone explains the absence, so verify activation first. Only afterward look at who the person is, how the connector behaves, and where the person connects from, since each of these can suppress the offer. The missing element is the **Continue with Claude** dialog box of sign-up from your connector, which is in beta.